**`allowManagedModsOnly` versus a policy mod in Claude Code**

`allowManagedModsOnly` is an option on Claude Code's built-in guard that refuses every user's mod, a mod being a plugin that runs code. An administrator who wants exactly that outcome needs no custom code and sets it in managed settings:

```json
{
  "pluginConfigs": {
    "cc-plugin-sec-default@builtin": {
      "options": { "allowManagedModsOnly": true }
    }
  }
}
```

Writing a policy mod of the organization's own is for finer cases: allowing some users' mods while refusing others, or recording what mods do.